Three Amazon S3 buckets at a courier firm are at different stages: one just registered, one prepared but idle, one serving the parcel-tracking chatbot. A developer's provisioning script has to tell them apart without anyone opening a browser.

The Admin API does this for Enterprise Frontier Safeguards (EFS) customer-owned storage, which is in beta. Each bucket's `status.type` gives its lifecycle stage:

- `pending_configuration`: registered but not yet activated. The Claude Console shows **Needs setup**.
- `available`: activated, with no workspace using it. The Console shows **Ready**.
- `active`: at least one workspace is set to use it. The Console shows **Active**.

The courier's three buckets would return those values in that order. The script should also handle `draining`, for a bucket that was used before but isn't now. And `active` describes assignment, not health: an `available` or `active` bucket whose `healthy` field is `false` appears as **Failed last check**.